How often are members hitting their spend limits, and where should an admin look first? Claude Enterprise answers both questions in one view. It charts this month's per-active-seat figure against earlier months, adds a forecast, and gives the number for all members as well as for the top 10% of spenders, called power users. It further points out which group or limit type contributes the largest share. This is the time at limit view, the first thing shown under Organization settings > Usage.